**The three main chunking strategies for RAG**

Size-based, structure-based and semantic-based chunking are the three primary ways to divide text into pieces for a RAG (Retrieval Augmented Generation) pipeline, as taught in the Claude Academy course "Claude with Amazon Bedrock":

- **Size-based** chunking divides text into strings of equal length.
- **Structure-based** chunking splits on document structure, such as headers, paragraphs or sections.
- **Semantic-based** chunking groups related sentences or sections using NLP (natural language processing) techniques.